A legal ops analyst has already described his company once while setting up an AI governance tool. Now the team is adding related plugins, and he would rather not type the same background again.

He can reuse it. In the `ai-governance-legal` plugin from Anthropic's claude-for-legal repository, the `## Company profile` section is by convention the first block of the practice profile, the file that the setup interview writes:

```
~/.claude/plugins/config/claude-for-legal/ai-governance-legal/CLAUDE.md
```

Because of that convention, the section is easy to locate at the top of the file. The plugin's README says that users who run other `-counsel` plugins can copy it across rather than re-entering the same context. He opens the file, selects the `## Company profile` block and copies it over for the other plugin.